**Client discretion over `includeContext` in MCP**

`includeContext` is the Model Context Protocol (MCP) sampling field with which a server asks the client to attach context to an LLM prompt, and it is not binding. The client MAY modify or ignore it without communicating this to the server. For example, a client could determine that respecting the field in a particular request would require sharing sensitive information with a server, and constrain its response accordingly. Sampling is deprecated as of protocol version `2026-07-28`.